**`programs.edc` belongs to a different program**

The abbreviation in `programs.edc` matches Enterprise Data Controls, the program that this Claude Platform user profile field reports. A platform can't offer Enterprise Data Controls to its customers. For a platform that offers Enterprise Frontier Safeguards (EFS), the field therefore doesn't apply. The customer's EFS status is kept in `programs.efs`, which is returned when the profile is retrieved with `GET /v1/user_profiles/{id}`.